# Decision guide: can my model and platform use structured outputs?

Structured outputs hold Claude's response to a JSON schema sent in the request. Before building on the feature, confirm two things: the platform you call Claude through and the model identifier you plan to send.

## First check: the platform

Structured outputs has stable status on each of these platforms:

- Claude API
- Amazon Bedrock
- Amazon Bedrock (bedrock-runtime)
- Claude Platform on AWS
- Claude Models on Google Cloud (Anthropic managed)
- Claude Models on Google Cloud (Google managed)
- Microsoft Foundry

## Second check: the model

Find your model's family in the table and look for its exact identifier.

| Family | Models that support structured outputs |
|---|---|
| Fable | `claude-fable-5-2`, `claude-fable-5-1`, `claude-fable-5` |
| Mythos | `claude-mythos-5-2`, `claude-mythos-5-1`, `claude-mythos-5`, `claude-mythos-preview` |
| Opus | `claude-opus-5-6`, `claude-opus-5-5`, `claude-opus-5`, `claude-opus-4-8`, `claude-opus-4-7`, `claude-opus-4-6`, `claude-opus-4-5-20251101` |
| Sonnet | `claude-sonnet-5-6`, `claude-sonnet-5-5`, `claude-sonnet-5`, `claude-sonnet-4-6` |
| Haiku | `claude-haiku-5-5`, `claude-haiku-4-5-20251001` |

## Reading the results

Support is stated per model version, so matching the family name is only half of the check. An application on Sonnet should be sending one of the four Sonnet identifiers, and one on Haiku should be sending one of the two Haiku identifiers. Opus has the longest list, with seven versions. Fable has three supported versions and Mythos has four, including `claude-mythos-preview`. Two identifiers end in a date, `claude-opus-4-5-20251101` and `claude-haiku-4-5-20251001`, and the date is part of the name.